A QA assistant for a web shop walks through checkout step by step, and a remote tool returns a screenshot at each step. Testers also attach their own pictures. When tracking how many images a request carries, the developer counts only the testers' uploads.

That count is too low. The assistant uses the MCP connector (beta) in the Messages API, which calls tools on remote Model Context Protocol (MCP) servers and returns their images under the `mcp-client-2026-11-21` header. Continuing the conversation means sending earlier assistant messages back unchanged, with their screenshots still inside the `mcp_tool_result` blocks.

Those returned screenshots count toward the request's image limits. The developer's tally for each new request should therefore cover both the testers' uploads and every `image` block in the tool results being resent from earlier turns.